**Every plugin suddenly has a null description. Did people delete them?**

*Odd morning! My audit script for the Claude Enterprise Plugins API flags plugins with no description, and today it flagged every one. Release notes are empty too. We use a customer-managed encryption key, if that's relevant.*

It is relevant. While your organization's customer-managed encryption key is unavailable, the five fields encrypted with it are returned as `null`: `display_name`, `description`, `manifest_version`, `release_notes`, and `components`. Those `null` values can appear on every plugin and version in a response. In that state, a `null` does not show that the author declared nothing. Check whether the key is available before treating the results as missing metadata, and rerun the audit after the key is restored.